**Q: Our telemetry destination is disabled right now. I believe I can still send it a test without changing its health status. True?**

True. The Claude API's beta Organization endpoint Test a Telemetry Destination accepts a disabled destination, and running it leaves the destination's configuration, `state` and `delivery_health` unchanged.

```
POST /v1/organizations/telemetry_destinations/{destination_id}/test
```

The call sends a single test span named `anthropic.test` to the OpenTelemetry destination, using the headers registered for it. The span is sent once, with no retries, and the endpoint then reports how the destination answered.